Can this key be used outside one workspace? An administrator reviewing API keys through the Claude Admin API answers that from the key's own record. A key restricted to a single workspace names that workspace, as in `{"type": "workspace", "workspace_id": "wrkspc_..."}`. A key able to work in several workspaces is reported at the organization level instead, as `{"type": "organization"}`. Both values appear in the `scope` field, which every key in the response includes.